# Reference card: the arguments of `client.Post` in Go

`client.Post` is one of the generic HTTP verb methods on an Anthropic Go SDK client, alongside `client.Get` and the others. These methods exist for endpoints that the library's typed methods do not cover, since the types describe only the documented Claude API.

```go
client := anthropic.NewClient(
	option.WithHeader("X-Some-Header", "custom_header_info"),
)

var (
	params map[string]any
	result *http.Response
)
err := client.Post(context.Background(), "/unspecified", params, &result)
if err != nil {
	panic(err.Error())
}
```

**Accepted types**

| What you send (`params`) | What you receive into (`result`) |
|---|---|
| An `io.Reader` | An `*http.Response` |
| A `[]byte` | A `[]byte` |
| An object that `encoding/json` can serialize | An object that `encoding/json` can deserialize into |
| A "...Params" struct from the library | A model from the library |

The rows are not pairings. The example sends a `map[string]any`, which is JSON serializable, and receives an `*http.Response`. Note that `params` goes in directly and `result` goes in by address.

**Client settings carry over.** The SDK is configured through functional options. A function from `github.com/anthropics/anthropic-sdk-go/v2/option` produces a `RequestOption`, meaning a closure that alters a `RequestConfig`. You can supply such closures to one request or, as above, to `anthropic.NewClient()`. The verb methods respect the options on the client. The `POST` to `/unspecified` therefore includes `X-Some-Header`, and client-level retry settings govern it too.